**Do PHP and Ruby treat clear-at on a user message the same way?**

*We have one service in each language, both on beta messages. What should each team look for when moving to Claude API version 2026-10-21?*

The rule is shared: the clear-at and output-config fields exist only on `BetaSystemMessageParam`, the beta class for system messages. The symptoms differ.

In the PHP SDK, `BetaMessageParam::with()` drops `clearAt` and `outputConfig` when the role is user or assistant, so look for calls that pass them with those roles.

In Ruby SDK v2, calling `clear_at` or `output_config` on a user or assistant message raises a `NoMethodError`. Those calls used to return `nil`, so look for code that reads the fields on every message regardless of role.